**Q: One of my skill-creator runs produced a `grading.json` with no `eval_feedback`. That means the file is incomplete, doesn't it?**

It doesn't. In the skill-creator plugin from Anthropic's `anthropics/claude-plugins-official` repository, `eval_feedback` is an optional field of `grading.json`, the grader agent's output. It is present only when the grader identifies issues worth raising, so a valid file can lack it.

The field holds improvement suggestions for the evals themselves. It contains `suggestions`, where each item has an `assertion` and a `reason`, and an `overall` comment:

```json
"eval_feedback": {
  "suggestions": [
    {
      "assertion": "The output includes the name 'John Smith'",
      "reason": "A hallucinated document that mentions the name would also pass"
    }
  ],
  "overall": "Assertions check presence but not correctness."
}
```